# Troubleshooting: identity problems while winding down Claude Enterprise

These entries apply to organizations moving from Claude Enterprise to Claude Desktop on 3P, the desktop app with inference routed through a third-party provider. IdP means identity provider, SCIM is directory sync from the IdP, and JIT is just-in-time provisioning.

**A removed user is back in the member list.**
The user was probably removed only in Claude. Such a user is added again the next time they log in with SSO. Remove the user from the IdP app as well.

**A user was removed from the IdP app but still appears as a member.**
Check the provisioning method. SCIM removes the user from Claude automatically. JIT does not, so an admin has to remove the user from the member list.

**You are unsure whether IdP removals will reach the new deployment.**
This matters when your Enterprise Admin Console organization shares the SCIM directory with the Claude Enterprise organization. Check the effect on the console organization before you remove users from the IdP app, not after.

**People use personal Claude accounts on your domain or network.**
Apply Restrict organization creation and Tenant Restrictions. If you manage the app with the Enterprise Admin Console, confirm that the new organization's ID is in the allowed list.

**Nobody can sign in to claude.ai after an IdP change.**
Contact Anthropic Support, and send the request from the email address of an Owner or the Primary Owner.